Claude Sonnet 5 offers high-resolution vision (2576px), a 1M context window and 128K max output on the Claude API. Among Sonnet models it is an earlier release, with near-Opus quality on coding and agentic work. Its tokenizer is new relative to Claude Sonnet 4.6: the same text comes out as about 30% more tokens.